A Claude Code plugin can load and still be partly broken when its dependency install produced no `node_modules` directory, since anything relying on the absent packages may fail to work. Claude Code flags this state in two places: `/plugin` inside a session and `claude plugin list` in the shell. The note on the plugin reads either `The packages it lists are not installed` or `were not installed, because ...`.